Claude Opus 5.6 and Claude Sonnet 5.6 are listed for Resumable Messages, the Messages API beta that continues a paused turn with a resumption token, on only some of these four platforms:

| Platform | Claude Opus 5.6 | Claude Sonnet 5.6 |
| --- | --- | --- |
| Amazon Bedrock | Not listed | Not listed |
| Amazon Bedrock (bedrock-runtime) | Not listed | Not listed |
| Claude Platform on AWS | Listed | Listed |
| Microsoft Foundry (hosted on Azure) | Not listed | Listed |